Sometimes the question about a Claude API response is what JSON a given property held, including whether it was absent or null. In the Anthropic Java SDK, the rule for finding out is to put an underscore in front of the property's method name. Applied to `id` on the result of a Messages request, with `client` as the `AnthropicClient` and `params` as the `MessageCreateParams`, it looks like this:

```java
JsonField<String> id = client.messages().create(params)._id();
```

What comes back from `_id()` is the raw JSON value, typed as `com.anthropic.core.JsonField`.